An office manager at a small film production company spends part of each week on company payment cards and on crew members asking to have spending approved. She wants to handle both by talking to Claude.

Her company's account is with Qonto, so the relevant tool is the Qonto plugin listed in the Claude marketplace. It relies on Qonto MCP, which brings a Qonto business account into Claude. With Qonto MCP connected, Claude can manage three types of card: debit, virtual, and flash cards. Claude can also handle team expense requests in the account.

She connects the plugin through "Add to Claude" on the listing, then asks Claude about a card or a crew member's expense request. Those actions run with the access she already holds in the Qonto app.